# What Reading an Agent Back Proves, and What It Doesn't

Claude Managed Agents, available in beta on Amazon Bedrock, lets you read an agent after you update it. The result confirms one kind of setting and leaves another unconfirmed.

## Policies: the read-back is the check

A toolset has a default permission policy in `default_config.permission_policy` (Java, PHP: `defaultConfig.permissionPolicy`; C#, Go: `DefaultConfig.PermissionPolicy`) and per-tool entries in `configs` (C#, Go: `Configs`). An entry's policy wins over the default. If you read an entry and send it back, it holds on to its old policy even when the default changes. Setting the default to `{"type": "always_ask"}`, which makes each call wait for approval, therefore leaves those entries as they were. Each one that names another policy needs `always_ask` as well.

After the update, read the agent again and look at every entry. Any entry showing a different policy calls for another update with `{"type": "always_ask"}` on that entry. This follow-up replaces the agent's `tools` (C#, Go: `Tools`) just as the first update did, so include everything you want to keep, above all the entries that disable tools.

## MCP names: the read-back is silent

MCP tools on Amazon Bedrock come from an Amazon Bedrock AgentCore Gateway. An entry in an MCP toolset whose name matches no tool is accepted without an error and appears in the read-back. The real tool ignores it and follows the toolset's `default_config`. A tool you intended to disable can remain enabled, and where the default is `auto` or `always_allow`, a call you wanted held for approval can run unapproved.

The gateway's tool list is the place to verify names. Repeat the comparison each time the gateway's targets or tools change.